**Q: Skills I never use in Claude Code are free to leave loaded, right?**

No. In Claude Code, every skill that loads takes up room in the conversation's context, and that holds for a loaded skill that goes unused too. This is the reason the `/skill-doctor` command is useful. It reports which loaded skills go unused and what each of them costs in context, so it shows you which skills to remove instead of leaving you to guess. To check your own setup, run:

```
/skill-doctor
```

Then look for the skills listed as unused, compare their context cost, and remove the ones you don't need.